**Q: Our web server is hardened pretty tightly. Which settings tend to get in the way of Continue with Claude sign-up from a connector?**

Review two of them for this beta flow, in which Claude offers sign-up to people adding your connector.

The first is the session cookie. With `SameSite=Strict`, Claude's request can be gone by the time the person returns to your server. Switch the cookie to `SameSite=Lax`.

The second is your Content Security Policy. A `form-action` directive can block the redirect, so the browser stays on your page after a form post. Add two entries to that directive: `https://auth.claude.com` and the origin of Claude's `redirect_uri`.